The key that signs agent identity tokens does a second job when a self-hosted Claude Managed Agents server uses workload authorization grants: it authenticates the OAuth client. For that reason the configuration has no client secret to store. If an authorization server requires a registered client, the operator enters that client's ID in the server's `agent_identity.wag.authorization_servers` entry, in the field named `client_id`.